**Default charts in `pptxgenjs`**

Default `pptxgenjs` charts render bare, with no title, no data labels and a dated palette, according to the `pptx` skill in Anthropic's anthropics/skills repository. The fix is to set `showTitle` plus `title`, `showValue: true` plus `dataLabelPosition`, and `chartColors: [...]` from the deck's palette. The skill also says to quiet the frame with `catAxisLabelColor`/`valAxisLabelColor`, `valGridLine: { color, size }` and the options below, where `showLegend: false` is for a single series.

```js
catGridLine: { style: "none" },
showLegend: false
```